**Three features in our app call Claude. Can traces tell me which feature sent a given request?**

Yes. With OpenTelemetry tracing, each Claude request can appear inside your application's own traces, linked to the user or feature that sent it. A trace is the full record of one request through your system, so the Claude call shows up as part of that record instead of sitting apart from it. Suppose your app has search, chat, and drafting features. When a Messages API request runs slowly, viewing it within your application's trace connects it to the drafting feature, say, or to the user whose action triggered it. Tracing comes from the Claude API and the Anthropic SDK.